`add`, `list`, `update` and `remove` are the Claude Admin API methods under `client.organization.workspaces.members` in the Python SDK. The first two begin with the workspace ID, and the last two begin with the user ID and take `workspace_id` by keyword. In a Claude Console organization, all except `list` are sent with an access token from `ANTHROPIC_AUTH_TOKEN` while `ANTHROPIC_API_KEY` is unset.

```python
client = anthropic.Anthropic()
ws = "wrkspc_01JwQvzr7rXLA5AGx3HKfFUJ"
user = "user_01WxYzAbCdEfGhJkMnPqRsTu"

client.organization.workspaces.members.add(
    ws, user_id=user, workspace_role="workspace_developer"
)
client.organization.workspaces.members.list(ws, limit=10)
client.organization.workspaces.members.update(
    user, workspace_id=ws, workspace_role="workspace_admin"
)
client.organization.workspaces.members.remove(user, workspace_id=ws)
```